**How does Keycloak know which MCP server a grant is meant for?**

*I figured it reads `resource` and restricts the token accordingly.*

It doesn't check `resource` at all. For self-hosted Claude Managed Agents, the realm boundary takes over that job: a realm serves the agents of a single deployment and a single MCP server with one tenant.

Plan on a fresh realm whenever you add an MCP server or a deployment, and run the realm setup once for each. Two MCP servers used by one deployment means two realms. The reason for the strictness is a concrete hazard of sharing a realm, where one MCP server can obtain a token that another server accepts.